**When a scheduled run gets rate-limited, how many times does it retry before giving up?**

Zero times, if the limit hits while the session is being created. A scheduled deployment in Claude Managed Agents (beta) writes a deployment run, its record of one trigger attempt, right away with the error type `session_rate_limited_error`. There is no retry, and the next attempt comes at the next scheduled occurrence. Rate limits that affect underlying API calls inside a session are a different matter: the session handles those itself. To spot rate-limited attempts, list failed runs with the Python SDK and look for that error type:

```python
for run in client.beta.deployment_runs.list(
    deployment_id=deployment.id,
    has_error=True,
):
    print(run.created_at, run.error.type, run.error.message)
```